Marcus spent an afternoon writing rules so that Claude Code refuses certain commands and asks before others. He also has a script that checks tool calls before they run. Now he wants to install a plugin that handles tool calls itself, and he needs to know which side wins.

The plugin is a mod: event handlers that run inside Claude Code with his permissions. A mod can approve many of the tool calls that his `deny` rules, his `ask` rules, or his `PreToolUse` hooks would otherwise stop, unless Claude Code's built-in guard prevents it. When the guard is loaded, a user's mod can't approve those calls by default. On Claude Code v2.1.333 or later, Marcus can confirm the guard in a local terminal session by searching the **Built-in** tab in `/plugin` for `cc-plugin-sec-default`.